`subagents.predefined_agents` and `advisor` must both be sent again when a Claude Managed Agents (beta) agent moves from `coordinator` to `multiagent_20261001`. That update replaces the entire `multiagent` block, and each omitted setting falls back to its default. For `subagents.predefined_agents`, the default is an empty list, so the agent loses the subagents that were listed. For `advisor`, the default is disabled, so the agent can no longer consult its advisor model. The rule changes after the move: on a `multiagent_20261001` agent, later updates preserve the stored value of anything they omit. Amazon Bedrock offers only `coordinator`.